# Three Downloads Compared: Files, Skill Versions and Eligibility Lists in the Claude API Beta

Files, skill versions and eligibility list versions in the Claude API beta share a path pattern. A GET on the resource's own path reads the resource, and a GET on that path plus `/content` downloads what it contains.

| Resource | Read | Download |
|---|---|---|
| File | GET `/v1/files/{file_id}` | GET `/v1/files/{file_id}/content` |
| Skill version | GET `/v1/skills/{skill_id}/versions/{version}` | GET `/v1/skills/{skill_id}/versions/{version}/content` |
| Eligibility list version | GET `/v1/user_profiles/eligibility_lists/{eligibility_list_id}` | GET `/v1/user_profiles/eligibility_lists/{eligibility_list_id}/content` |

**Files.** The read call is named Get File Metadata, and the download call is Download File. The remaining file endpoints are Upload File (POST `/v1/files`), List Files (GET `/v1/files`) and Delete File (DELETE `/v1/files/{file_id}`).

**Skill versions.** The download delivers the version's content as a zip archive. Versions sit under a skill, which has its own endpoints: POST `/v1/skills` creates a skill, GET `/v1/skills` lists skills, and GET or DELETE on `/v1/skills/{skill_id}` reads or deletes one. On `/v1/skills/{skill_id}/versions`, POST creates a version and GET lists the versions. DELETE on `/v1/skills/{skill_id}/versions/{version}` removes a single version.

**Eligibility list versions.** Both the read and the download can be called only by platforms that Anthropic has approved for this. The download also comes with a check to perform: compare the length and SHA-256 of the downloaded copy with the version's `file.size_bytes` and `file.sha256`, and download the file again if either one differs.